Three reviewers handle a normal pull request on a video-transcoding service well, but a sweeping locking refactor touches far more files than they can cover. The developer wants the lead agent to know when to change approach. Claude Managed Agents (beta) gives a coordinator two routes: spawning subagents into threads, and workflow runs, which handle work with many pieces better than a roster. The switching point belongs in the coordinator's `system` prompt. In the Python `client.beta.agents.create` call for the lead:

```python
system="Make the change yourself. Then send the changed paths and invariants to three Concurrency reviewers. When the change touches more files than three reviewers can cover, start a workflow run that gives each file to a Concurrency reviewer instead."
```

List the reviewer agent for workflows in the lead's `multiagent_20261001` config as well:

```python
"workflows": {"type": "enabled", "predefined_agents": [reviewer.id],
              "inline_agents": {"type": "disabled"}}
```